HIPAA readiness stands alone for protected health information (PHI) on Claude in Microsoft Foundry: it is the arrangement to use, and legacy zero data retention (Legacy ZDR) isn't needed on top of it. Its coverage has limits. Claude Code through Microsoft Foundry is not covered, so PHI has to stay out of those sessions. Further exclusions appear under "What HIPAA readiness does not cover", which should be read before any PHI is sent.